A manufacturing company's infrastructure engineer deploys internal services on a private network address, on port 8443, with certificates from an in-house authority. She plans to do the same for a service that screens employees' Claude requests.

That layout won't work for Inference hooks, the Claude Enterprise feature in which Anthropic calls your AI security server for allow or deny verdicts. Anthropic has to reach the server, and three of her habits conflict with the hosting requirements:

- The endpoint must be an `https://` URL on port 443.
- The host must be publicly routable. Private, loopback, and carrier-grade NAT ranges are refused at connect time.
- The certificate must validate against the public CA trust store.

One arrangement is a TLS-terminating reverse proxy on a public host the company controls, listening on 443 with a publicly trusted certificate and forwarding to her service.